A property manager named Devon looks after several rental units and spends part of each day jumping between services: one to check a piece of information, another to make something happen, and a third to adjust the automatic routines he has set up. He would like to do all three kinds of work from one conversation.

According to the IFTTT listing in the Claude marketplace, connecting IFTTT to Claude covers those three needs. Claude can run actions, query data, and manage a user's automations, and the listing says this works across 1,000+ services. The integration's tool list includes `run_action` and `run_query`, whose names match the first two jobs. Devon connects it by choosing "Add to Claude" on claude.com/marketplace/plugins/ifttt.